**As I understand it, SDKAuth returning 0 in the Zoom Windows Meeting SDK doesn't mean I'm authenticated yet, only that I should wait for the callback. Correct?**

Correct. According to the Windows Meeting SDK authentication guide in the Zoom plugin from Anthropic's knowledge-work-plugins repository, `SDKAuth` returns an `SDKError`, and `0` (`SDKERR_SUCCESS`) is a good result after which the app waits for the callback. The authentication result itself arrives in `onAuthenticationReturn`. A non-zero return value is an immediate error, and the guide's advice in that case is to check the format of the JWT (JSON Web Token). To see which case applies, log the value:

```cpp
SDKError err = g_authService->SDKAuth(authContext);
std::cout << "SDKAuth returned: " << err << std::endl;
```

Here `g_authService` is the app's `IAuthService` pointer.